A Continue with Claude page is something a connector developer may add, but doesn't have to, when supporting sign-up with Claude (a Beta Service). It appears after Claude sends `idp_hint=claude` and shows your site before the person moves on to Claude's approval page. The page has one button, worded with an allowed phrase. Put your product's name on it, since a visitor might come from a plugin, meaning a bundle of connectors and tools, that another party published.